A game studio on Claude Enterprise has a Python finance script, a TypeScript admin panel and a Go backend. A developer asked to add per-employee spending caps to all three tries to find the methods on each client.

He is looking for the Spend Limits API, which each SDK places under its beta organization namespace:

| SDK | Path |
| --- | --- |
| Python | `client.beta.organization.spend_limits` |
| TypeScript | `client.beta.organization.spendLimits` |
| C#, Go | `client.Beta.Organization.SpendLimits` |
| Java | `client.beta().organization().spendLimits()` |
| PHP | `$client->beta->organization->spendLimits` |
| Rust | `client.beta().organization().spend_limits()` |

The Python, TypeScript and Go rows cover his three codebases. For work in a terminal, the `ant` CLI groups the same endpoints under `ant beta:organization:spend-limits`. Whichever route he picks, the calls authenticate with an Enterprise Admin API key.